**Which document operations cost money**

Worried about charges, the maintainer of a camera-gear rental assistant avoids checking which manuals are already stored for Claude. She tracks them in a spreadsheet and rarely removes outdated ones.

With the Claude Platform Files API, which stores uploads so that messages can reference them by `file_id`, that caution saves nothing. Uploading, listing and deleting files are all free. A Python housekeeping script can run as often as needed:

```python
for f in client.files.list():
    print(f"{f.id}: {f.filename} ({f.size_bytes} bytes)")

client.files.delete("file_011CNha8iCJcU1wXNR6q4V8w")
```

The charge comes when a file is used in a message: its content is billed as input tokens. A lens manual costs nothing to upload, while a Messages API request that references it pays for that content as input. Her cost estimate should therefore follow how the manuals are used in messages, not how often the stored set is managed.